After reading that agents can now look back over earlier work and tidy their saved memory, a freelance developer wants to try it for a client's project and asks what it takes to switch it on. The capability is dreaming in Claude Managed Agents, which reviews an agent's past sessions alongside its memory store and produces a reorganized version of that memory. Anthropic's changelog entry of May 6, 2026 calls dreaming a research preview and gives two conditions for using it. First, it sits behind a beta header:

```
dreaming-2026-04-21
```

Second, developers need to request access. The freelancer therefore needs both: access obtained by request, and the `dreaming-2026-04-21` beta header.